**`thinking`, `thinking_budget` and `max_tokens` together**

`thinking`, `thinking_budget` and `max_tokens` shape the requests that a self-hosted Claude Managed Agents server makes to a model, and all three live in the model's `models.settings` entry. `thinking` picks the thinking mode to request, either `enabled` or `adaptive`. `thinking_budget` is the number of tokens that the server sends as the budget with `thinking: enabled`. `max_tokens` is the value used on each model call, and it can't be higher than the model's output limit.